**Where to see what Claude Tag is spending**

Someone who wants to know how much Claude Tag, the Claude participant in Slack channels, has spent so far, how much it is projected to spend, which channels account for the cost, or what kinds of work drive it only needs permission to view the Analytics dashboard. All of those figures are on a view-only page in claude.ai, reached through Analytics › Claude Tag. Limits are not edited there; an Owner sets them on the Usage page.